Small bills leave little room for savings on the Claude API, and validating any change costs paid runs and effort. A hobby project with light traffic can go through a full cost review and find that no lever would repay that work. The reviewer has not failed and has no need to pad the report with marginal suggestions. The honest deliverable is an empty shortlist, stated directly as a successful finding.